**One credential per PHP client after the `2026-10-21` upgrade**

Older releases of the Anthropic PHP SDK let a client carry an API key and an authentication token together, putting the key in `X-Api-Key` and the token in `Authorization`. Version 1, which uses Claude API version `2026-10-21`, allows a single credential. Choose `apiKey`, `authToken`, or `credentials`, and omit the others or set them to `null`:

```php
$client = new Client(apiKey: $key);
```

Blank strings don't mark an argument as unused. They count as supplied, and `apiKey: ''` alone produces a client without any credential. Supplying two or more makes the `Anthropic\Client` constructor throw `\InvalidArgumentException`.